**I assumed an enterprise data feature like EFS would be a paid add-on with its own quota. What's the surcharge?**

There isn't one. Anthropic does not charge for Enterprise Frontier Safeguards (EFS), its beta Zero Data Retention offering for eligible organizations. API pricing stays the same, rate limits stay the same, and turning EFS on does not alter model behavior. The cost to plan for comes from your cloud provider. EFS writes Sealed Safety Data (encrypted prompts, responses, and model reasoning) to a bucket that you own, and the provider bills that storage in the usual way. Reads, writes, and data egress are all part of that bill.